An `environment_variable` credential from a Claude Managed Agents (beta) vault appears inside the sandbox only as an opaque placeholder. When the agent starts an outbound request, the placeholder is replaced with the real secret at egress, the point where the request leaves, so the value stays hidden from the agent. The approach works for clients that put the secret into the request verbatim. Self-hosted sandboxes are not supported yet; to reproduce the behavior there, operate your own proxy that performs the placeholder swap at egress.